**Q: Where can I learn to hook Claude up to my own functions? And does it cover web search too?**

The "Tool use with Claude" module of the Claude Academy course "Building with the Claude API" covers both. Following an introduction and a project overview, it has lessons on Tool functions, Tool schemas, Handling message blocks and Sending tool results. It continues with Multi-turn conversations with tools, Implementing multiple turns, Using multiple tools and Fine grained tool calling. Two specific tools get a lesson each, The text edit tool and The web search tool, so web search is included. The module closes with a quiz on tool use with Claude.